`client.beta.messages.stream` in the Python SDK can send a task budget (a Claude API beta), the advisory token allowance for an agentic loop. The call is used as a context manager, and `stream.get_final_message()` returns the response. Both `effort` and `task_budget` go inside `output_config`, while `max_tokens` stays at the top level as its own parameter.

```python
client = anthropic.Anthropic()

with client.beta.messages.stream(
    model="claude-opus-5-6",
    max_tokens=128000,
    output_config={
        "effort": "high",
        "task_budget": {"type": "tokens", "total": 64000},
    },
    messages=[
        {"role": "user", "content": "Review the codebase and propose a refactor plan."}
    ],
    betas=["task-budgets-2026-03-13"],
) as stream:
    response = stream.get_final_message()
```